**Members locked out after an access change**

People in your Claude Console organization could sign in with Claude yesterday and can't today. That happens when an OAuth app that Anthropic hasn't approved stops being limited to the organization: until approval, access belongs to test users alone. To protect up to 10 members, add them as test users in the very save that makes the change. Had the app been approved, anyone could sign in after a few minutes. The change in this beta feature is called opening the app to other people.